**The subagent `description` field and delegation**

`description` is the field of a Claude Agent SDK subagent definition that lets Claude match tasks to that subagent. A subagent is a separate agent instance to which the main agent can hand a focused subtask. When Claude isn't delegating, rewrite the description so that it explains exactly when the subagent should be used. This Python definition states the occasion directly.

```python
agents = {
    "code-analyzer": AgentDefinition(
        description="Use for static code analysis and architecture review",
        prompt="You are a code architecture analyst.",
        tools=["Read", "Grep", "Glob"],
    )
}
```